Zero retention sounds like the strictest setting available, so a developer at a physical-therapy scheduling vendor proposes it for a feature that condenses patients' treatment histories. The vendor processes protected health information (PHI) and has a Business Associate Agreement (BAA) with Anthropic.

The proposal has to be dropped. Enterprise Frontier Safeguards (EFS), the beta Zero Data Retention offering for Claude's most capable models, is not a HIPAA-eligible service, and a BAA does not cover it. PHI must not be sent to any workspace that uses EFS.

Access is restricted as well. On Claude Platform, accepting the terms grants EFS only to organizations that don't process PHI, and the vendor's BAA doesn't alter that rule. The treatment-history feature has to stay out of EFS workspaces, whichever Claude model it calls.